A sign shop automates its vinyl-cutting software, and the executor crashes with a missing-key error whenever a click arrives with no position attached.

Such calls are valid in the Claude API's computer use toolset, `computer_toolset_20260801`, which works with Claude Opus 5.5. The `coordinate` input is optional for `left_click`, `right_click`, `middle_click`, `double_click`, `triple_click` and `scroll`. Without it, the action happens at the current cursor position.

Two members never carry a position. `left_mouse_down` and `left_mouse_up` take `{}` and press or release the left button wherever the cursor is. The cursor is placed first with `mouse_move`, which moves or hovers without clicking:

```json
{ "name": "mouse_move", "toolset_name": "computer", "input": { "coordinate": [320, 240] } }
```

```json
{ "name": "left_mouse_down", "toolset_name": "computer", "input": {} }
```

These excerpts omit `type` and `id`. The executor should fall back to the pointer's location when `coordinate` is absent.